An owner of a small consulting firm spends her evenings typing replies to client questions. She would like the answers prepared for her, yet she still wants to read each one before it goes out, and she has never programmed anything.

Jared Sires at Anthropic built a tool with that shape. According to Anthropic's June 5, 2026 article, he created CLAFTS, short for Claude Drafts, with Claude Code despite having no coding experience. CLAFTS is an application that lives inside Gmail and uses the Claude API to draft replies to customer emails. When Sires opens his drafts folder at the end of the day, the responses are waiting for his review. He admitted that the word "code" in Claude Code's name "made me feel a little bit intimidated just to even start," and the tool took multiple iterations.